# Questions about how far a Compliance Access Key reaches

**Which scopes can the key hold?**
A Compliance Access Key, the Claude Compliance API credential for Claude Enterprise organizations, takes one or more of `read:compliance_activities`, `read:compliance_user_data`, `delete:compliance_user_data` and `read:compliance_org_data`.

**Do scopes alone determine access?**
No. Coverage is a separate choice that is also made at creation. A key made for a single organization stays within it, whereas a key made for the parent organization can access all organizations beneath that parent. Parent-level keys come from the Centralized Management procedure, not from the usual steps on the claude.ai **API** settings page.

**Can one key read Activity Feed events across a whole tenant?**
Yes, when it has `read:compliance_activities` and covers the parent organization. It then reads events for the parent and for every linked organization, the term for a workload organization under the parent.

**Does any of these scopes work outside the Compliance API?**
`read:compliance_org_data` does. Through the Admin API it reads your organization's plugins and plugin marketplaces, down to members' personal plugins and the files in them. Your organization's connectors and members' connector requests are readable too (in beta).

**Is data read with the organization scope anonymous?**
Those Admin API reads are not. User IDs appear in them, and some include names and email addresses. Listing users or group members is still a separate matter that needs `read:compliance_user_data`.

**What can the delete scope remove?**
With `delete:compliance_user_data`, a key can permanently delete user chats, files, projects and code artifacts.